**I'm reading an MCP server's code and it sends `roots/list`. Why would a server ask for that?**

There are two typical reasons. A Model Context Protocol (MCP) server sends `roots/list` to the client when it needs to understand the file system structure, or when it needs to access specific locations that the client has permission to read from. The client replies with roots, which are directories or files the server can operate on, each identified by a URI such as `file:///home/user/projects/myproject`.

The code you are reading relies on a deprecated feature: `roots/list` is deprecated as of protocol version 2026-07-28, though it stays in the specification for at least twelve months.